The green of the 'finance' label that the Accounting Email Listener applies in Gmail comes from the hex value `#16a765`, set as `backgroundColor`, paired with `#ffffff` as `textColor`. In this Python script from the email-agent demo of the anthropics/claude-agent-sdk-demos repository, the setting reads `'color': {'backgroundColor': '#16a765', 'textColor': '#ffffff'}`. Anyone who wants another label color replaces the hex value, which sits inside the `create_or_get_label()` method.